**`HookMatcher`: `matcher` and `timeout` (Python Agent SDK)**

`HookMatcher` decides which tool calls a set of hook callbacks runs on in the Python Agent SDK. With `matcher="Bash"`, its hooks run on Bash tool calls. Without a `matcher`, it matches every tool. Passing `timeout=120` allows the hook 2 minutes, and leaving `timeout` out applies the per-event default timeout.

```python
HookMatcher(matcher="Bash", hooks=[validate_bash_command], timeout=120)  # Bash calls, 2 min
HookMatcher(hooks=[log_tool_use])  # all tools, per-event default timeout
```

Both `validate_bash_command` and `log_tool_use` stand for async hook callbacks defined in your own code.